A supervising attorney is about to read a license review memo and wants to know three things at a glance: how far each citation can be trusted, who has to sign off, and whether the document is marked as work product.

The oss-review skill in the ip-legal plugin of Anthropic's claude-for-legal repository checks all three before a memo is delivered. Source tags must be applied to citations, with no `verify` tags stripped. The approver must be named per the practice profile, the team's configuration file. The output must carry the work-product header.

Tags include `[OSI]`, `[SPDX]`, `[FSF]`, `[user provided]`, `[web search — verify]` and `[model knowledge — verify]`. The skill warns that citations tagged `verify` carry higher fabrication risk, so those markers show her which citations need checking.